While reviewing a teammate's code for a choir's Android rehearsal app, Hana notices that the app begins listening for news about the meeting's state only after the call that enters the meeting has finished. She wonders whether that timing is right.

According to the Android Join/Start Pattern, it is too late. This example document, part of the Meeting SDK skill in the partner-built Zoom plugin in Anthropic's knowledge-work-plugins repository, says that in the join (attendee) flow the app subscribes to meeting status callbacks before the join call returns. Those callbacks are how the SDK reports the meeting's status to the app.

The subscription is the fourth item of the attendee flow, listed after the backend's short-lived SDK signature/JWT, the verified SDK initialization, and the join with a normalized meeting number and passcode. Hana asks her teammate to move the subscription earlier, so that it is in place while the join call is still running.